**The Responses API and Claude's OpenAI SDK compatibility layer**

OpenAI's Responses API, reached at `POST /v1/responses`, is not supported by the Claude API's OpenAI SDK compatibility layer, the feature that lets official OpenAI SDKs call Claude models. The interface to use is Chat Completions, at `POST /v1/chat/completions`. Code that was built on the Responses API therefore has to be moved to Chat Completions before it can test a Claude model through the layer. In the OpenAI Python SDK, the Chat Completions method is `client.chat.completions.create`.